# Troubleshooting Claude Opus 5.6 deployments

## The Claude API returns a 400 error

One cause to check is data retention. Claude Opus 5.6 requires 30-day data retention, with one exception: organizations that are eligible to use it with zero data retention. A Claude API request that fails this requirement is rejected with a 400 error. Any organization that uses zero data retention, or that reaches the model through a cloud platform, should look up the model-specific data retention requirements before sending traffic.

## The same configuration was copied to Amazon Bedrock

Check the model ID. On Amazon Bedrock (bedrock-runtime), Claude Opus 5.6 is `global.anthropic.claude-opus-5-6`. The short form, `claude-opus-5-6`, belongs to the Claude API, Microsoft Foundry, Claude Platform on AWS, and both variants of Claude Models on Google Cloud (Google managed and Anthropic managed).

## Setup on Microsoft Foundry isn't working

Verify the hosting option along with the ID. Foundry uses `claude-opus-5-6`, and the model needs the **Hosted on Anthropic** option on that platform.

## A batch job was designed for 300k output tokens

The `output-300k-2026-03-24` beta header raises output to as much as 300k tokens on the Message Batches API, but only for certain models:

- Claude Opus 5.5, Opus 5, Opus 4.8, Opus 4.7 and Opus 4.6
- Claude Sonnet 5.5, Sonnet 5 and Sonnet 4.6
- Claude Haiku 5.5

Claude Opus 5.6 doesn't appear in that list. A job that used the header with Claude Opus 5.5 shouldn't assume the 300k limit carries over after a change of model.